**Q: What actually goes inside `annotations` on `@mcp.tool`, and what do those hint flags mean?**

In the example tool from the Python guide of Anthropic's mcp-builder skill, the `annotations` dictionary passed to FastMCP's `@mcp.tool` decorator holds a human-readable title and four boolean hints:

```python
annotations={
    "title": "Human-Readable Tool Title",
    "readOnlyHint": True,
    "destructiveHint": False,
    "idempotentHint": True,
    "openWorldHint": False
}
```

The guide explains each value as set here. With `readOnlyHint` at `True`, the tool does not modify the environment. With `destructiveHint` at `False`, it performs no destructive operations. Setting `idempotentHint` to `True` means repeated calls have no additional effect, and `openWorldHint` at `False` means the tool does not interact with external entities.